Keeping feature branches and pull-request runs from matching a GitHub Actions federation rule takes one extra claim check. In Workload Identity Federation for the Claude API, the rule decides which workflow runs can exchange GitHub's token for an Anthropic access token. To trust only a protected branch, such as `main` or the team's release branch, put its ref under the rule's `claims`, as in `"ref": "refs/heads/main"`.